**I just removed an old card from my Claude billing page. I'm a bit nervous: could it still get charged when my plan renews, or by auto-reload?**

No. Once you remove a card in Settings > Billing on a web-purchased Claude Pro, Max, or Ultra subscription, it isn't used for future renewals or for auto-reload unless you add it back. Removing is different from replacing. If you only update your default payment method, the previous card stays saved and, depending on your account, may be charged when the default card is declined. Choosing "Remove" from the card's three-dot menu (More actions) is the step that takes it out of use.